Why would a project to automate payments for hurt employees slip by months over one figure? A project manager new to insurance software asks this after seeing how much schedule her team set aside for it. The figure is pre-injury average weekly earnings, an average of 52 weeks of gross earnings used in workers' compensation. In Anthropic's customer story on DXC Technology, Bill Pieroni, DXC's Global AI, Strategy & Growth Executive, calls it "the number the whole claim rides on." His reasoning is direct: "It drives every weekly payment that follows. It's highly regulated and it's unforgiving." The story adds that projects tend to fall months behind getting this calculation right. DXC chose this number as the center of a workers' compensation use case built on Claude.